A team adding Claude-written summaries to a hotel booking back office copies some Anthropic C# SDK example code into their long-lived project. The same code compiled in a fresh test project, but here the compiler cannot resolve calls like `Select` and `OfType`.

The likely difference is `ImplicitUsings`, the project setting that brings common namespaces in without explicit lines. The SDK's example code assumes it is on, and `dotnet new console` turns it on. The team should look in their `.csproj` for this line:

```xml
<ImplicitUsings>enable</ImplicitUsings>
```

If it is absent, they add whichever of these `using` lines the code needs at the top of the file:

```csharp
using System.Linq;
using System.Collections.Generic;
using System.Threading.Tasks;
using System.IO;
```

These go alongside the SDK's own lines, such as `using Anthropic;` and `using Anthropic.Models.Messages;` for non-beta Claude API requests.